"What can the newest AI systems do for a security review that older ones couldn't?" An engineering director asks this while deciding whether to revisit an experiment his team dropped. Philip Martin, Uber's Chief Information Security Officer, gave his answer in an interview Anthropic published on October 13, 2026. He said the really big difference between prior models and today's frontier models is their ability to incorporate additional context over long time horizons and, as a result, "generate really specific outputs." Martin described how this works at Uber: during security reviews or threat modeling for a given service application, the team can let the models consume much more about the service. That includes the code itself, design documents, issues in Jira, and historical context on what the service is supposed to do and what it interacts with.